Before each deployment, someone on a fitness-coaching app's team opens a web page, reads off the limits for Claude Haiku 4.5, and compares them by eye with constants in the code. The developer wants the release script to do this check without a human.

The Models API is the tool for it. It lets code query a model's limits and capabilities programmatically, and that includes Claude Haiku 4.5, whose Claude API ID is `claude-haiku-4-5-20251001`. The release script can ask the Models API and compare the answer with the app's own settings.

For reference, Claude Haiku 4.5 has a 200K-token context window and a 64K-token max output. The check stays useful if the team migrates from this legacy model to Claude Haiku 5.5, whose published figures are 1M and 128K.